**`session.status_idle` and `requires_action`**

`session.status_idle` is an event in a Claude Managed Agents session's stream, and its `stop_reason.type` says why the session went idle. The value `requires_action` means the agent is waiting on a custom tool, and `stop_reason.event_ids` lists the IDs of the pending `agent.custom_tool_use` events. On any other stop reason, such as `end_turn` or `retries_exhausted`, the Claude Cookbook's Python client loop exits:

```python
if event.type == "session.status_idle":
    if event.stop_reason.type != "requires_action":
        done = True
        break
    for event_id in event.stop_reason.event_ids:
        call = pending_tool_calls.pop(event_id)
```

`pending_tool_calls` maps event IDs to the stored custom tool events.